**Running a gateway on Google Cloud without a key file**

A Claude apps gateway hosted on Cloud Run or GCE can call Google Cloud's Agent Platform as the service's own service account, provided that account holds `roles/aiplatform.user`. A gateway on GKE uses Workload Identity: a GCP service account is bound to the gateway's Kubernetes service account, which carries the annotation `iam.gke.io/gcp-service-account: claude-gateway@<proj>.iam.gserviceaccount.com`. For all three platforms, the `vertex` upstream in `gateway.yaml` takes an empty `auth` block:

```yaml
  - provider: vertex
    region: us-east5
    project_id: example-prod
    auth: {}
```